**App status and test apps in Linked billing (beta)**

A Linked billing app is a product's OAuth registration in the Claude Console, and it lets customers pay for Claude API usage in that product through their own Claude organization. A newly created app starts in testing. In that status, the developer can try linking with the production app and its test users. Registering a second app for testing is allowed but optional. Apps share none of the following: each has its own connections, test users, status, and operator service account (the account that bills linked customers). Linked billing is part of Claude Platform OAuth, a Beta Service.